**Three kinds of excess in a verified proof, compared**

The math-olympiad skill in Anthropic's claude-plugins-official repository hands each verified proof to a fresh presentation agent, whose job is to find the cleanest write-up. Among the anti-patterns that the skill's file `presentation_prompts.md` asks this agent to catch, three describe a proof that carries more than it needs. They differ in what is excessive.

| Anti-pattern | What is excessive | How to recognize it |
|---|---|---|
| Overkill construction | The strength of a bound | The bound proved is parametrically stronger than what the next line consumes |
| Unnecessary generality | The scope of the statement | The result is proved for all $n$, the problem asks about $n=3$, and the general case adds no insight, only indices |
| Orphan lemma | The packaging of a short argument | The lemma is stated, proved, cited once and three lines long |

An overkill construction is detected by comparing a line with the one that follows it. When the next line uses less than was established, the agent should weaken the bound until it is tight. The presentation prompt gives a case: where a double exponential works and a linear function also works, the linear one should be used.

Unnecessary generality is measured against the problem statement. The definition carries a condition, since the general case counts as a flaw when it contributes indices and no insight.

An orphan lemma is found by counting citations and lines. The instruction for it is short: "Inline it." A lemma that is used twice, or whose statement alone clarifies the structure, stays standalone under the prompt's rule on lemma granularity.